**Question:** I'm building an admin report and want to see how much each connector gets used across our organization. Does the Claude API have something for that, and will it all come back in one response?

**Answer:** The Claude API has a beta endpoint for this called Get Connector Usage, which sits under organization analytics:

```
GET /v1/organizations/analytics/connectors
```

It returns your organization's usage broken down per connector, for a given day. Don't count on a single response holding everything, because the endpoint uses cursor-based pagination. That means results are split into pages, with a cursor marking the position from which the next page continues. Your report should keep fetching pages until it has the whole day's per-connector usage.